# Questions to Ask Before Setting a Claude API Workspace Rate-Limit Override

**Which endpoint makes the change?**

Set Workspace Rate Limits handles rate-limit overrides for a workspace in the Claude API:

```
POST /v1/organizations/workspaces/{workspace_id}/rate_limits/{rate_limit_id}
```

It acts on one rate-limit group in the workspace. Removing an override uses the same endpoint, because it both sets and clears overrides.

**Will a workspace input-token limit take the place of the organization's limit?**

It will not. A workspace limit may have the type `input_tokens_per_minute` or the type `input_tokens_per_minute_cache_aware`, and in both cases it applies alongside the organization's limit. The organization's limit stays in effect for that workspace.

**Does the workspace's traffic read mostly from the cache?**

If so, the type of limit deserves attention. Cache reads, meaning input read from the cache, count toward a workspace limit of type `input_tokens_per_minute`. As a result, that limit can reject cache-heavy requests at a time when the organization's limit still has room. Spare capacity at the organization level is no assurance that such requests will pass the workspace limit.

**Which definitions in the API reference are relevant?**

For workspace rate limits, the Claude API reference defines two objects, `WorkspaceRateLimitUpdateValue` and `WorkspaceRateLimitValue`. They appear next to `WorkspaceRateLimitType`, the rate limiter type to which the two input-token values named above belong.